**Why not keep one string per message when collecting Claude Managed Agents deltas? The `index` field looks like noise.**

The index tells you which content block the text belongs to. In an `event_delta` (the beta preview event that carries a text fragment), `event_id` names the message being extended and `delta.index` names the content block inside it. A single string per message would merge separate blocks, so key your temporary map by both values. In Python:

```python
previews = {}

def on_delta(event):
    key = (event.event_id, event.delta.index)
    previews[key] = previews.get(key, "") + event.delta.content.text
```

No separate event opens a block. The first delta for an index creates the entry, and each later one appends its `delta.content.text`. When the buffered `agent.message` arrives, discard these entries and render its content.